**Permitting the Git host is only half of the GitHub example's setup**

An operator allows the Git host in the settings of a self-hosted Claude Managed Agents server, which is what repository work requires, and then tries the example agent from Anthropic's hosted guide to accessing GitHub. One permission is still missing. That particular agent also needs a host on a different list, the allowlist for MCP servers, and the host to add is `api.githubcopilot.com`.